A request to the Claude Messages API that could not be processed produces an error. One that was processed produces a response, but success alone doesn't say whether the text is finished, cut short, waiting on a tool or declined. The application therefore needs a second check before it chooses between using the reply as it stands, continuing the conversation, retrying and falling back to another model. That check is a branch on `stop_reason`, which every successful response carries and which gives Claude's reason for stopping.